Exposure to capital gains distributions in a saved portfolio, household or model can be examined with Advisor Center analytics from within a Claude chat. The analysis appears inline as one section and includes items such as distribution cut-offs and estimate status. Within the BlackRock Advisor Center plugin, the skill that performs it is named `tax-and-capital-gains-analysis`.